The interview guide structure in the user-research skill of Anthropic's Design plugin has five timed parts:

1. Warm-up (5 min) builds rapport and explains the session.
2. Context (10 min) is for understanding the participant's current workflow.
3. Deep dive (20 min) explores the specific topic.
4. Reaction (10 min) shows concepts or prototypes.
5. Wrap-up (5 min) asks whether anything was missed and thanks the participant.